**On-demand compaction drops four kinds of content**

On-demand compaction (Claude API beta, header `compact-2026-09-04`) swaps earlier messages for one `compaction` block holding a text summary and a signature. The summary can't carry:

- images
- documents
- `container_upload` blocks
- fetched URLs

Whichever of these sat inside the summarized messages is gone as soon as the block replaces them. An application should restate or re-upload whatever a later turn still depends on.